# Test plan: a week-over-week spend monitor for Claude Enterprise

**System under test.** A job that compares each member's last 7 days of spend with the 7 days before and flags a jump of three times or more than... the chosen multiple, here three. Its input is this Python SDK query to the Usage and Cost Analytics API:

```python
cost_rows = client.beta.organization.analytics.cost.list(
    starting_at="2026-06-09T00:00:00Z",
    ending_at="2026-06-23T00:00:00Z",
    time_bucket_width="1d",
    actor_types=["user_actor"],
    group_by=["actor"],
    limit=1000,
)
```

**Test 1: bucket width present.** Confirm that the request includes `time_bucket_width="1d"`. Leaving it out yields one row per member, sorted by highest spend by default, which cannot be split into two weeks.

**Test 2: sparse member.** Feed in a member with rows for only five dates. Daily rows exist just for days with usage, so the job must assign each row to a week by its `starting_at` and not by its position.

**Test 3: series across pages.** Place one member's rows on two pages. The API paginates with an opaque cursor, and the job passes only if it sets an explicit `limit` and reads every page before grouping by `group.actor.user_id`.

**Test 4: threshold.** A member with 2,000 in the prior week and 7,000 in the recent week is flagged. One with 2,000 and 3,000 is not.

**Test 5: unsettled last day.** Recent cost can still change, and the final day might be partial. With the exclusion option on, both dates move 1 day earlier, to `2026-06-08T00:00:00Z` and `2026-06-22T00:00:00Z`.

**Test 6: action.** For a flagged member, the job offers two responses: adjust the cap with the Spend Limits API call `POST /v1/organizations/spend_limits`, or contact the member.